An attorney who set up Anthropic's `litigation-legal` plugin while employed in-house now advises several companies. He tries `/litigation-legal:matter-workspace` to create a separate space for one of them and gets an explanation in place of a new folder.

His practice-level CLAUDE.md shows `Enabled` as `✗` under `## Matter workspaces`. The `matter-workspace` skill tells Claude not to error in that case, because the disabled state is the expected one for in-house users with one client. Claude instead says that matter workspaces are off and that the plugin works from practice-level context automatically. For users who actually work across multiple clients, the message suggests re-running the setup interview and selecting a private-practice setting:

```
/litigation-legal:cold-start-interview --redo
```

That is his route. Someone with a single client is told they don't need `/matter-workspace` at all.